**Q: I'm getting a permission error on `client.beta.memory_stores.create` in the knowledge-wiki quickstart. What should I do?**

Ask your organization's admin. The knowledge-wiki quickstart in anthropics/claude-quickstarts runs entirely on Managed Agents (beta), which covers memory stores, agents, sessions and dynamic workflows. Managed Agents is enabled by default for API organizations, and the SDK sends the beta headers itself. The quickstart's setup instructions give two things to ask the admin about: whether Managed Agents was turned off for the organization, and whether your API key was restricted. The same advice applies to a permission error on `client.beta.agents.create`.